Side-channel metrics are the per-case measurements that an eval of a Claude app tracks in addition to output quality, such as latency, cost, output length and tool-call count. Which ones to track is decided while designing the grading, and the test is whether a metric matters for the product flow being evaluated. At the same point, the developer names any hard product ceiling, meaning a limit that the app cannot exceed. "Must answer in under 10 s" is an example of one.